**Q: Grepped our config for the workspace ID in a Claude 404 message and got zero hits. Is the API looking at some other workspace?**

Not necessarily. The 404 `not_found_error` with the message "Workspace `<uuid>` not found." names the workspace by its UUID, not by the `wrkspc_` ID that you sent, so a text search won't match.

The error means your `anthropic-workspace-id` header points to a workspace outside the Developer API key's reach. Causes to check include:

- The workspace doesn't exist.
- The key works only in a different workspace.
- The key is scoped to the organization, and its owner can't access that workspace.

Compare the header value with the key's scope first, then confirm the owner's access.